Pasting a Google file link into a Claude conversation, or asking for a new Google doc, sheet, or deck, lets Claude create and edit the file from the chat. Where the setup supports it, a pane next to the conversation shows the file. What Claude can reach follows the Google sharing permissions the user already has. This works through Anthropic's Google Docs, Sheets, and Slides connectors, in beta as of October 6, 2026.